A restaurant lookup written in Swift can run on the user's iPhone while Claude decides when to call it. Apple's Foundation Models framework does the executing, on the device, once Claude makes the call. With Claude for Foundation Models (beta; requires iOS, macOS, visionOS or watchOS 27), nothing Claude-specific is added: make the type conform to `Tool` and list it in the session's ordinary `tools:` array.

```swift
let model = ClaudeLanguageModel(name: .sonnet5, auth: auth)
let session = LanguageModelSession(model: model, tools: [FindRestaurantsTool()])
```